**I'm trying to size up the work before I wrap the Zoom Video SDK API in a client library. Roughly how big is it, and where is most of it?**

The Video SDK API reference in the partner-built Zoom plugin for Claude counts 38 endpoint operations spread over 28 path templates. There are more operations than paths because some paths accept several HTTP methods. The operations are grouped under 4 tags. Sessions is by far the largest with 21 operations. Byos Storage (Bring Your Own Storage) has 6, Cloud Recording has 6, and Video SDK Reports has 5. More than half of your wrapper will therefore deal with the Sessions tag.